# Decision guide: is reg-gap-analysis the right tool?

The reg-gap-analysis skill in the ai-governance-legal plugin (Anthropic's claude-for-legal repository) compares an AI regulation with a team's current governance posture. The situations below show when it fits and when something else is needed.

**You know of a specific regulatory change.** Use the skill. It runs when someone points it at a change.

**You want to hear about changes as they happen.** The skill does not do this, because it is the manual version and does not track regulation proactively. Look to the regulatory-legal plugin, if it is installed. That plugin watches feeds and starts the gap analysis automatically when something relevant changes.

**A use case was just triaged and hit a regulatory trigger.** The skill fits. In that case the gap analysis runs on the specific requirement for that use case type.

**You expect to be compliant already.** A run still leaves a record. The skill tells Claude to write the document even when the finding is "no gaps, we're compliant." That document is evidence that the team looked, and it gives a baseline for when the regulation is amended.

**You need the gaps closed.** The skill will plan the fixes, but it will not implement them.

**The question calls for specialized sector knowledge.** Healthcare AI and financial services model risk management are the skill's own examples. It is not a substitute for sector-specific legal counsel in such areas, so that counsel is still required.